The wait tool is a required part of async tools on the Claude Messages API, the feature in which an application answers a slow call with `status: "running"` and sends the real result later. It has to be declared in the request's `tools` array:

```json
{ "type": "wait_20261101", "name": "wait" }
```

Claude calls `wait` when it has nothing else to do or say until a result arrives. The application is the one that answers this call, which puts the waiting on the application's side.